# Worked example: delegating a Slack channel on the Enterprise plan

Priya is an Owner of a Claude organization on the Enterprise plan. Her company uses Claude Tag, so Claude takes part in the `#mobile-app` Slack channel, and she wants the team lead, Tomas, to run its setup.

**Naming a channel manager.** Priya names Tomas a channel manager for `#mobile-app`. As an Owner she can do this. A Claude Tag admin could also do it, provided that admin's role sets **Identity & Access** to **Can manage**.

**What Tomas gains.** When Tomas opens the channel's Configure page on claude.ai, it includes extra editable cards:

- the channel's default model, on the **General** tab
- **GitHub repositories**, on the **Tools and access** tab
- **Access bundles**, also on the **Tools and access** tab

**What the rest of the team can do.** Mei, a developer, is in the channel and belongs to the Claude organization. No admin has restricted editing to admins, so she adds a line to the **Channel instructions** field asking Claude to keep answers short. A person in the channel who isn't a member of the Claude organization couldn't make that edit.

**What Priya sees.** She later opens the channel's page in Claude Tag admin settings and finds Mei's line in its **Channel instructions** field. Both places write the same instructions, so an edit Priya makes there shows up on the Configure page as well.

**Quieting the channel.** The team prefers that Claude answer only when @-mentioned. Tomas adjusts **How Claude participates** on the Configure page, the setting that governs replies without an @-mention.